**Picking a client ID for a self-hosted deployment**

The deployment's issuer URL can't serve as the ID when an authorization server demands a client for a self-hosted Claude Managed Agents deployment's workload authorization grants. Choose another ID, and permit the JWT bearer grant type alone. Expect assertions addressed in `aud` to the authorization server's issuer URL and expiring 150 seconds after `iat`, and honor a given `jti` a single time. Servers that need no client skip this. The registration uses the deployment's key set with `private_key_jwt`.